**Overly broad or vague requests for Anthropic user data**

When a government's demand for user information sweeps too widely, or is unclear about what it seeks, Anthropic may turn it down. Overbreadth and vagueness are the two stated reasons for a possible rejection, and every request is also checked to confirm that it is legally valid. The option to refuse is part of Anthropic's policy on governmental requests for user information.